**Where to view details or appeal an account hold reported by Claude Code**

A user whose account has been placed on hold can see details or appeal at https://claude.ai/restricted. Claude Code prints that link inside two messages, both classed as authentication errors. One reads `Your account is on hold and can't sign in to Claude Code. View details or appeal: https://claude.ai/restricted`, and the other reads `Your account is on hold and can't use Claude Code. View details or appeal: https://claude.ai/restricted`.